**When did smart reports, surveys and pooled budgets become available for Claude Enterprise, and can every organization use them?**

Anthropic announced in an article dated October 28, 2026 that smart reports, in-app surveys, and pooled group budgets were generally available for Claude Enterprise. General availability does not mean identical access for every customer, though. Anthropic noted that availability varies by configuration, and it named two cases in particular: organizations with a HIPAA configuration and organizations that use customer-managed encryption keys. For eligibility and detailed setup steps for each of the three features, Anthropic pointed customers to the Help Center.